Three teammates share a copy of the email-agent demo from the anthropics/claude-agent-sdk-demos repository, and each works differently. One lives in the shell with SQLite tools, another prefers quick one-off commands through Bun, and the third wants the step written into a script that can be checked in. All of them need to bring the email database schema up to date.

The demo supports all three habits, because it offers three ways to run a database migration (a SQL file that changes the schema). The first is manual, feeding the file to the SQLite CLI with `sqlite3`. The second runs an inline script through `bun run -e`. The third is programmatic, a TypeScript file that opens the database with `bun:sqlite`. Each one applies `database/migrations/add-imap-uid.sql` to `database/emails.db`, so the choice comes down to the tool a person prefers.